Under each streamed draft, a grant-proposal writing tool shows a footer with why Claude stopped and how many tokens it wrote. The reason is always empty, because the code reads it from the first event, and the count comes from adding up every number that goes by.

Both values come from `message_delta`, the Claude Messages API stream event that reports top-level changes to the final `Message`. In `message_start`, `stop_reason` is still `null`. The final `stop_reason` and `stop_sequence` arrive in the `delta` of `message_delta`:

```json
{"type": "message_delta", "delta": {"stop_reason": "end_turn", "stop_sequence": null}, "usage": {"output_tokens": 15}}
```

The token counts in this event's `usage` field are cumulative. Each is a running total, not the increase since the previous event. A stream can have more than one `message_delta`, so the footer should overwrite its count with the latest `output_tokens` value instead of summing.